**My app's loading spinner just sits there during tool calls**

*So we built a little assistant on the Messages API, and whenever a tool gets involved the interface looks frozen. People think it crashed! I assumed that's simply how tool use goes. Is it?*

Claude Academy treats this as a fixable problem. Its course "Tool use with the Messages API" has a lesson titled "Streaming tool calls: No more frozen spinners", which puts forward streaming of tool calls as the answer to a loading indicator that appears stuck. The lesson is the second of two under the heading "Parallel and streamed tool calls". It follows "Parallel tool calling: Cut the latency", which is the lesson aimed at shortening the wait.